**How much of a tool do you have to build?**

The amount of work depends on the kind of Claude Platform tool. If you write the schema (the description of the tool's input) and also execute every call, you have defined your own tool. If Anthropic supplies the schema but execution still falls to your application, as with `bash` or `text_editor`, it is an Anthropic-schema client tool. If your application contains no handler code at all because Anthropic's infrastructure runs the operation, as with `web_search`, it is a server tool.